The `standup` command of the Slack plugin in anthropics/knowledge-work-plugins gives Claude a fixed template for its output. A heading carries the user's display name and today's date, and three bulleted sections follow. The Blockers section may simply read "None".

```
*Standup for <display name> — <today's date>*

*Done:*
- Item 1
- Item 2

*Doing:*
- Item 1

*Blockers:*
- None / Item 1
```